**Two pairing codes in one reply on Enterprise Grid**

Kofi administers Slack Enterprise Grid for a university, where many workspaces sit under one Slack organization. He asks Claude for a code to link Slack with the university's Claude organization, expects a single string, and gets two. He wonders whether one is a duplicate.

Both are intended. When a Grid org admin sends `@Claude connect` to set up Claude Tag, the Claude app in Slack, the reply includes two different pairing codes, told apart by their prefixes:

* a workspace code, starting with `workspace_`
* a Grid-wide code, starting with `enterprise_`

Pairing codes are single-use and expire 15 minutes after Claude posts them, so the one Kofi chooses should be pasted on the setup page right away. If it times out, he sends `@Claude connect` again.